**I remember Claude Code refusing Sonnet 5.5 as an advisor for Opus 4.8, while the reverse pairing worked. A colleague says it's the other way around. Who's right?**

You're describing versions before v2.1.287, and your colleague is describing the current ranking. Before v2.1.287, Claude Code ranked several pairings differently. It showed the "less capable" note for a Sonnet 5.5 advisor with an Opus 4.7 or Opus 4.8 main model, and it now accepts those pairings. Those older versions also attached some advisors that now trigger the note, such as an Opus 4.8 advisor on a Sonnet 5.5 main model.

From v2.1.287 on, Sonnet 5.5 can advise Opus 4.7 or Opus 4.8. An Opus 4.8 advisor stays selected but isn't attached to a Sonnet 5.5 main model's requests.